With `--overlap`, you set how far back `axt-verify run` re-reads the Activity Feed when checking the beta Access Transparency transparency log. The default start is 7 days, measured by `created_at`, before the newest event the previous run read. That exceeds the feed's 2-business-day delivery time, so events listed late or out of order are still picked up. Anything older than the window is not re-checked by `run`. Keep the events you export, and compare them with a fresh re-export to detect an older event removed from or rewritten on the feed.